`resumption` is a beta setting in Anthropic's API for continuing a response that stopped at a limit. Support for it arrived in version 2.24.0 of Anthropic's `ant` command-line tool, released on 2026-12-22. Using it takes two steps: send the `resumption-2026-10-08` beta, and enable `resumption`. The same release added `server_timeout_minutes`, a separate parameter that sets how long the server works on a request.